Setup with the MyChatBot connector for Claude begins with the business's website. The user points Claude at the site, and Claude drafts the AI sales agent: its name, its greeting and how it should sell. Claude then presents the draft on a single card for approval. According to MyChatBot's marketplace listing, nothing is created until the user says so.